Every Friday night, an agent compiles standings for an amateur soccer league. The organizer writes in to say that nothing has arrived for three weeks. The developer finds one failed run and no sessions after it, although she upgraded the agent's model some time ago.

The Friday job is a scheduled deployment in Claude Managed Agents (beta), which starts sessions on a schedule. Scheduled deployments keep the old agent version after an agent is updated, so this one still pointed at the version with the old model. When that model was retired, the next scheduled run failed and the deployment stopped starting sessions, which accounts for the silent weeks.

The remedy is to move the deployment to the new agent version. Claude Managed Agents doesn't move agents to newer models, so this step belongs on the upgrade checklist before the retirement date shown on the Model deprecations page.